To chart how often a real-estate photo-captioning service calls Claude, its developer filters logs for `aiplatform.googleapis.com`. The count looks too low. The service uses Claude Models on Google Cloud (Google managed), where Google operates Claude models as part of Agent Platform, and that offering has more than one possible host:

```
aiplatform.googleapis.com
aiplatform.us.rep.googleapis.com
aiplatform.eu.rep.googleapis.com
{region}-aiplatform.googleapis.com
```

An exact match on the first host misses requests sent to the other three. The URL path gives a filter that works for all of them: it contains `.../publishers/anthropic/models/{model}` and ends in `:rawPredict` or `:streamRawPredict`, the second being the streaming endpoint.

The developer can match on that path segment and accept both endings. Requests to `claude.googleapis.com` stay out of this chart, because they belong to Claude Models on Google Cloud (Anthropic managed).